A more contextual analytics query can be written once earlier results are in hand. Shopify's Vice-President & Head of Machine Learning, Andrew McNamara, described this pattern: a merchant asks a question, the assistant looks up certain products, writes analytics queries, and uses what it finds to write a better query. Anthropic's case study on Shopify calls this an agentic loop. The assistant that runs it, built on Claude and using Claude Sonnet 4.5 when the case study appeared, is Shopify's Sidekick.